The Cost Optimization page from Anthropic holds the current measured expectations for Claude API cost levers, the techniques such as prompt caching and batch processing that lower spend. When that page can't be fetched, a cost audit doesn't substitute remembered numbers for those measurements. It sizes each lever's expected effect in relative buckets, which compare levers with one another and contain no figures. The report also states that the fetch failed.